**I'm about to test my MCP App's in-view tools, and my message box lets me pick Chat or Cowork. Which one should I pick?**

Seeing that choice tells you something more important: your account doesn't have the unified Claude experience, which merges chat and Cowork into one. App tools, the tools that an MCP App view registers so Claude can change what it shows, are tested on the web in a conversation with that unified experience.

On Team and Enterprise plans, an Owner or Primary Owner controls it through the **Chat and Cowork unified** setting in **Organization settings > Capabilities**. Also keep in mind that app tools aren't available in every organization or conversation, so the account you test with may still lack them.